**Are Managed Agents webhooks GA yet? Which platforms, and what about ZDR?**

They are still in beta. Webhooks for Claude Managed Agents fall under the beta header `managed-agents-2026-04-01`, and they have beta status on two platforms: the Claude API and Claude Platform on AWS.

On zero data retention (ZDR), the feature is not eligible, with one exception: self-hosted Managed Agents under Legacy ZDR. Keep in mind that Managed Agents sessions are stateful resources. A session's transcript persists until you delete it, so it does not go away simply because the agent stopped working.